**Q: I use Claude's Compliance API. Which event tells me someone switched on the combined Chat and Cowork experience for our organization?**

Look for the activity type `org_chat_cowork_unified_enabled` (object name `OrgChatCoworkUnifiedEnabled`). It records that the organization's setting for the unified Chat and Cowork experience was turned on. You can list these records with the Compliance API's activity feed endpoint and a type filter:

```
GET /v1/compliance/activities?activity_types[]=org_chat_cowork_unified_enabled
```

Each record carries an `actor` along with `current_value` and `previous_value`. Those two value fields are optional and can be a boolean or null, so your parser should accept a record in which they are missing or null. Turning the same setting off produces a separate activity type, `org_chat_cowork_unified_disabled`.